A partner at a small law firm is reviewing tools before the associates start using them. He asks whether the part of the regulatory-legal plugin that deals with separate clients does any legal analysis, or something narrower.

It does something narrower. In Anthropic's claude-for-legal repository, the regulatory-legal plugin's matter-workspace skill describes itself as a "thin file-management layer." Its intended users are multi-client practitioners in private practice, whether solo, at a small firm or at a large firm. Such practitioners work across many matters, and the skill states its purpose directly: context from one matter must not leak into another.

Its work is therefore done on files. It creates matter folders, records which matter is active and archives closed ones. The partner's small firm falls within the group that the skill names.